**Q: New to this, so bear with me. If I use the Zoom Video SDK on the web, do I have to write every piece of the interface by hand?**

Not necessarily. The `build-zoom-video-sdk-app` skill, found in the Zoom plugin of Anthropic's knowledge-work-plugins repository, lists two UI options for the Zoom Video SDK on the web. The first is the UI Toolkit, a low-code option made of pre-built React components. The second is a custom UI, which you build yourself using the SDK APIs. The skill introduces both options by saying that the Video SDK gives you full control over the UI, and the UI Toolkit is the one that supplies ready-made components.